Which Bedrock route should a wedding-seating planner use? Its developer has settled on Claude Sonnet 5.6 for Messages API requests and wants to dial down the work spent on small guest lists.

The effort parameter does that: `output_config.effort` on the request controls how many tokens Claude spends, and lower levels give up some capability for speed and cost. The two Bedrock platforms differ in coverage. For the Messages API, seven models are listed for effort on Amazon Bedrock (bedrock-runtime) but not on Amazon Bedrock:

- Claude Fable 5.2
- Claude Mythos 5.2
- Claude Opus 5.6, Claude Opus 4.6 and Claude Opus 4.5
- Claude Sonnet 5.6 and Claude Sonnet 4.6

Claude Sonnet 5.6 is among them, so the planner belongs on Amazon Bedrock (bedrock-runtime). Staying on Amazon Bedrock would mean picking a model listed there, such as Claude Sonnet 5.5.